**Data preparation inside `transfer_labels`**

`transfer_labels`, the pipeline function in the scvi-tools label transfer reference of Anthropic's bio-research plugin, prepares the reference by copying `X` into `layers["counts"]`. It selects highly variable genes with scanpy's `seurat_v3` flavor on that layer, 3000 genes by default, and keeps only those genes. The query is later subset to the reference's `var_names` and receives its own `counts` layer.

```python
adata_ref = adata_ref.copy()
adata_ref.layers["counts"] = adata_ref.X.copy()

sc.pp.highly_variable_genes(
    adata_ref,
    n_top_genes=n_top_genes,
    flavor="seurat_v3",
    batch_key=batch_key,
    layer="counts"
)
adata_ref = adata_ref[:, adata_ref.var["highly_variable"]].copy()

adata_query = adata_query[:, adata_ref.var_names].copy()
adata_query.layers["counts"] = adata_query.X.copy()
```